Ten to twenty documents is the number a supervising professor is asked to aim for when setting up Anthropic's legal-clinic plugin for a law school clinic. The handbook, intake forms, filing guides, local rules, example case files, sample motions and sample client letters all count. A professor does not have to explain what a clinic document looks like, because an uploaded file is read and its format is matched directly. That approach, called templates-first, and the document target both belong to `/legal-clinic:cold-start-interview` in anthropics/claude-for-legal.